The link-hygiene skill is part of the Linkly plugin for Claude. It audits, shortens, and tracks the links found in a document, a README, or a campaign. Among its functions are bulk-shortening links with consistent UTM tags, checking how links perform on clicks, and using Linkly analytics to find links that are dead or underperforming.